**Is the progress update text exactly what Claude wrote?**

*I'm sizing a status bar around it. I'm also wondering whether Claude loses detail when I pass the short version back on the next request.*

The text is a summary. On Claude API models that support progress updates (beta), such as Claude Fable 5, Claude writes a note before a tool call, and the `thinking` block returns a summary of that note. It normally runs a sentence or two, but don't build code that depends on that length. Let your status bar cope with longer or shorter text.

Passing it back loses nothing: when you send the block to the API again, Claude gets the full note rather than just the summary you saw.